When a host using a Zoom Meeting SDK app on Windows must approve or refuse a request to record locally, it works with an `IRequestLocalRecordingPrivilegeHandler`. `GetRequesterId()` tells who asked, `GrantLocalRecordingPrivilege()` approves, and `DenyLocalRecordingPrivilege()` refuses. As the partner-built Zoom plugin's local recording guide shows, this handler is passed to the host's recording event listener in the callback `onLocalRecordingPrivilegeRequested`.

```cpp
// Host received a recording privilege request
virtual void onLocalRecordingPrivilegeRequested(
    ZOOMSDK::IRequestLocalRecordingPrivilegeHandler* handler
) override;
```